**Implementing `str_replace_based_edit_tool`: the order of work**

`str_replace_based_edit_tool`, the Claude API text editor tool, is a client-side tool: it runs in the developer's environment. Implementing it involves four steps:

1. Initialize the editor implementation with helper functions for file operations.
2. Handle editor tool calls according to their command type: `view`, `str_replace`, `create` or `insert`.
3. Implement security measures, such as path validation and permissions checks.
4. Process Claude's responses by extracting the tool calls and handling them.

Writing an input schema is not among the steps, since that schema is built into Claude's model.